**Q: I've been poking at prompts by trial and error for weeks and would love something more systematic. Does the Claude Academy Vertex AI course actually teach how to write them, or is it all setup and code?**

It teaches prompt writing in a dedicated module. In the Claude Academy course "Claude with Google Cloud's Vertex AI", the third module is "Prompt engineering techniques". An opening lesson on prompt engineering is followed by four technique lessons: being clear and direct, being specific, structuring prompts with XML tags, and providing examples. The module finishes with a quiz on prompt engineering techniques. It sits right after the prompt evaluation module and before the module on tool use.